`messages` keeps a mixed tool exchange in the order it happened. After a Claude API turn in which Claude called both a server tool (executed by the API) and a client tool (executed by your code), later requests include three entries: the first response with the role `assistant`, your `user` message of `tool_result` blocks, and the next response as a second `assistant` message. Any other tool-use exchange accumulates the same way. In the Python SDK, with `response` as the first reply and `continuation` as the second:

```python
messages = [
    *messages,
    {"role": "assistant", "content": response.content},
    {"role": "user", "content": tool_results},
    {"role": "assistant", "content": continuation.content},
]
```